"I could open it yesterday, and I never knew what I was allowed to do with it anyway," a product designer tells her workspace administrator about a Claude session a colleague had shared. The administrator has two questions: what access was granted, and why it ended.

Both have a field in the Compliance API activity feed at `GET /v1/compliance/activities`. The `session_share_created` activity, logged when a session share is created, has `access_level`, a string holding the access level granted for the share. The `session_share_revoked` activity, logged when a share is revoked, has `reason`, a string saying why.

```
GET /v1/compliance/activities?activity_types[]=session_share_created&activity_types[]=session_share_revoked
```

He pairs the two records by their `share_id`. `access_level`, `reason` and `share_id` are all optional and nullable, so a revocation may arrive with no explanation attached, and a creation record may not state an access level.